The proxy inside a Claude Enterprise MCP tunnel stack has a certificate that somebody must issue and later renew. That party is you if the install uses the third certificate option, in which the certificate authority (CA) key sits in your own certificate system. With a setup token, or when you supply just the CA, the setup component of the stack takes care of it. This proxy certificate is called the server certificate.